Existing workers need reconfiguring when you adopt a self-hosted Claude Managed Agents server. A worker is a process that polls for work, and your server has its own workers, separate from the hosted service. If you already run self-hosted sandboxes with the hosted Claude Managed Agents service, you can point those same workers at your server instead of starting over.